**I have a Claude API key. That's all I need for the Cookbook's MongoDB RAG tutorial, right?**

No, a Claude key alone won't get you through it. The Claude Cookbook tutorial "How to build a RAG system using Claude and MongoDB" (March 6, 2024) lists three credentials:

- a Claude API key
- a VoyageAI API key
- a Hugging Face access token

Each one maps to a different job in the Python notebook. Claude generates the chatbot's responses, VoyageAI supplies the embedding model, and the Hugging Face token authorizes the download of the Parquet files that hold the tech news dataset. Gather all three before you start running cells.